Priya manages operations at a small furniture workshop and has two jobs ahead of her. She needs a new setup in Fibery for the production queue, and she wants the workspace that her colleagues have used for some time to be reviewed. She asks whether this takes two separate add-ons for Claude.

One plugin covers both. The Fibery plugin in the Claude marketplace lists two components under "What's included". The first, `fibery-architect`, designs and builds a ready-to-run Fibery Space for any process in the connected workspace, or changes one the team already runs. The second, `fibery-health`, checks the health of a Fibery workspace or Space. Priya's production queue is work for `fibery-architect`, and her review of the existing workspace is work for `fibery-health`. Both are included in the plugin, which she adds through "Add to Claude" on its claude.com listing.